**Every time I quit Claude Desktop on third-party (3P) on my Linux box, my Google sign-in and MCP logins are gone. Aren't those saved?**

Usually they are. OAuth tokens from in-app Google sign-in and from MCP servers with `oauth: true` (in `managedMcpServers` or an `org-plugins/` plugin) are stored in the application-data directory, encrypted with the OS secure storage: GNOME Keyring or KWallet on Linux, Keychain on macOS, DPAPI on Windows.

On Linux without an unlocked keyring, Claude Desktop 20.10192.0 or later keeps these tokens only in memory until you quit, which fits your symptom. Check whether your keyring is unlocked. Claude Desktop 20.12914.0 or later does the same on a Mac whose keychain can't be opened, and on Windows while secure storage isn't available.